**How the Enterprise Search digest decides its scope and its order**

Enterprise Search is a plugin in Anthropic's GitHub repository anthropics/knowledge-work-plugins. It is designed primarily for Cowork, Anthropic's agentic desktop application, and also works in Claude Code. One of its skills, `digest`, instructs Claude to scan recent activity across the user's connected sources, such as chat, email, cloud storage and a project tracker, and to produce a structured summary.

The first decision is the time window. The skill accepts `--daily`, `--weekly` or `--since <date>`. When the user supplies none of these flags, Claude is told to fall back to `--daily`, which covers the last 24 hours.

The second decision is organization. A digest could be arranged tool by tool, but the skill directs Claude to group by topic or project instead. Its stated reason is that "users care about what happened, not where it happened." Related activity from several tools is therefore merged under a single project heading.

Order is the third decision. Action items, which include direct requests to the user, tasks assigned or due soon, questions awaiting a response and review requests, should always be listed first. The skill calls them "the most actionable part of a digest." In the skill's template they appear ahead of decisions, topic groups, mentions and updated documents.

The last decision concerns how much each entry says. Claude is asked to put enough context in every item that the reader can judge whether to dig deeper without clicking through to the underlying message or document.